"Jump to page 4" is the button that a cinema chain's developer wants on his plugin browser. He has stared at the long token in each list response, and he plans to decode it and build the token for any page he likes.

The Plugins API, available to Claude Enterprise organizations, paginates with an opaque cursor: a string that only the server interprets. A list response carries `next_page`, and the client sends that value back, unchanged, as the `page` parameter of the following request:

```
GET /v1/organizations/plugins
GET /v1/organizations/plugins?page=<next_page from the previous response>
```

The walk ends when `next_page` is `null`. The cursor must never be parsed, modified, or constructed by the client. To offer numbered pages, he can fetch the list in order, keep the rows, and slice them in his own application.